Rosalind runs the monthly planning meeting at a housewares distributor that keeps its plans in TrueGradient. She wants to ask Claude questions about demand and stock, and she wants the answers to come from signed-off numbers rather than drafts.

TrueGradient Planning Analysis, a plugin listed in the Claude plugin marketplace, is aimed at that need. Its listing describes it as five skills that make Claude answer demand, supply and inventory questions "from final, approved TrueGradient data only." The skills handle forecast lookup with uncertainty intervals, accuracy and bias measurement, forecast-risk ranking, forecast-family change comparison, and supply and inventory analysis.

To use it, Rosalind selects "Add to Claude" on the plugin's marketplace page. The plugin also requires the TrueGradient connector, which is published in Claude's connector directory.